**Q: New tunnel vs. existing tunnel with programmatic access on Claude Platform. What changes in setup?**

Two things change for MCP tunnels (research preview): whether `TUNNEL_ID` is set, and where the Workload Identity Federation rule comes from.

For a new tunnel made by the setup component, leave `TUNNEL_ID` unset and create the federation rule directly on the Workload identity page of the Claude Console (`platform.claude.com/keys/workload-identity`).

For an existing tunnel, create it in the Console with **Set up programmatic access** turned on, record its ID, and export it before running setup:

```bash
export TUNNEL_ID=tnl_...
docker compose run --rm setup
```

Either way, record the federation rule ID (`fdrl_...`) and your organization ID, because setup reads them from `ANTHROPIC_FEDERATION_RULE_ID` and `ANTHROPIC_ORGANIZATION_ID`.